**When you point an AI tool at a COBOL codebase, what does it do first?**

In the process that Anthropic describes for AI-assisted COBOL modernization, the first phase is automated exploration and discovery. AI reads the entire codebase and maps its structure. It identifies program entry points, traces execution paths through called subroutines, maps data flows between modules, and documents dependencies that span hundreds of files. Workflow documentation comes out of the same analysis. By following data from input to output, AI can produce diagrams and written descriptions of processing pipelines, including ones that, as Anthropic puts it, "nobody remembers building but everyone depends on."